A cell leader has an operator's complaint that a milled face "looks wrong" and suggests attaching an estimated roughness number to make the report seem more solid. The ncr-writeup skill in Anthropic's Claude for Manufacturing plugin tells Claude not to do this. A subjective finding, meaning one based on observation with no measurable requirement cited, must not be converted into a measured one by inventing a number for it.

The skill directs Claude to a question instead: could the characteristic be measured? Its reasoning is that often it can be and nobody did it. For the milled face, Claude would leave the operator's observation as it stands and ask the cell leader whether the surface could actually be measured.